**Dropped data versus different text**

Python's toml 0.10.2 skips None in just one place, the scalar branch of `dump_sections`; inside an inline table it writes `k = "None"`. The scratch-baseline TypeScript port (Translation B) said in its documentation that it "mirrors" Python, yet its `dumpInlineTable` discarded null/undefined entries without notice. The rulebook-guided port (Translation A) wrote `k = "null"` and so preserved the entry. Since B lost data, the verdict went to the rulebook. The remaining `"null"`/`"None"` wording difference, common to both ports, was proposed for acceptance as Amendment 7 in row 12 of the run1-toml difference report, from Anthropic's code-migration-kit-with-claude-code.